Claude Tag cost attribution assigns channel spend to at most one Slack user at a time. For work that someone asked for, the spend goes to the person who asked: each of Claude's replies is attributed to the member whose message Claude was responding to. A thread in which several people address Claude therefore has its spend split across them. The results appear in the Claude Enterprise Analytics API's beta cost endpoint when grouped by `claude_tag_user_id`.